The `title` body parameter of Update Session, the beta Managed Agents operation, sets a session's human-readable title, from 1 to 500 characters. A body that sets it looks the same at `api.anthropic.com`, on Claude Platform on AWS and on Google Cloud (Anthropic managed):

```json
{"title": "Order #1234 inquiry"}
```

Each platform has its own URL and authentication, yet this JSON is sent unchanged to all three.